**Only the last digit of the version changed**

*Question:* I've run self-hosted Claude Managed Agents for a while, and I back up the database before every update out of habit. The release I'm about to install differs from ours only in the third number. Is the backup still required, and do I need downtime?

*Answer:* What you describe is a patch release, and a patch release has no database migration (no schema change). You can skip the backup, and you can skip the release-specific changes listed under the "From" headings of the upgrade procedure. Downtime depends on the platform. On Kubernetes, you can leave your servers running during a patch upgrade. That allowance is given for Kubernetes only, so don't assume it for Docker Compose. All of this holds only when the first two numbers stay the same.